A developer inherits a smart-home companion app that turns typed requests such as "dim the kitchen" into device actions. The feature is switched off, with a comment saying the model call to the Claude API broke in February 2026. The model ID in the code is `claude-3-5-haiku-20241022`.

That is Claude Haiku 3.5. Anthropic told developers on December 19, 2025 that the model was deprecated, and its retirement took effect on February 19, 2026. From then on, requests to it on the Claude API fail, which explains the comment.

The feature can return on `claude-haiku-4-5-20251001`, the recommended replacement for Claude Haiku 3.5. After changing the ID, he should try a range of household commands on the new model to measure how it handles them, then switch the feature back on.